**Will an upgrade refresh the MCP tunnel images that I built for our forward proxy?**

*We added our forward proxy's CA certificate to the Claude Enterprise MCP tunnel stack images a while back. I figured the next upgrade would pick up new images by itself.*

It won't. An upgrade of the tunnel stack keeps the digests that you pinned, so your deployment would still point at the images from your earlier build.

Before each upgrade, repeat the five steps for adding the forward proxy's CA (certificate authority) to the images, and build on the new release. Pinning the digests is part of those five steps, so include it. Only those five steps need repeating; the rest of the forward proxy setup doesn't have to be redone for this purpose.